**Running a script when another folder joins the session**

Tomás works across several related repositories. Partway through a Claude Code session he often brings in a second folder, then runs his own setup script by hand, and about half the time he forgets.

A hook, which is an action tied to an event in Claude Code, can replace the manual step. Claude Code 2.1.219 (July 24, 2026) added the `DirectoryAdded` hook. It fires after a new working directory is registered mid-session, and two routes trigger it:

- the `/add-dir` command
- the SDK `register_repo_root` control request

Tomás can attach his setup work to `DirectoryAdded`. Because the hook fires after registration, the directory is already one of the session's working directories. A colleague who drives sessions through the SDK gets the same event from `register_repo_root`.